Why does a news site's video player stall? The site reliability agent built to investigate can open pages and take screenshots, but it never inspects the requests a page makes, although the team wrote a handler for that.

Four members of the Claude API browser toolset are off by default: `javascript_exec`, `file_upload`, `read_console` and `read_network`. Turn one on through the `configs` map:

```json
{
  "type": "browser_toolset_20260801",
  "configs": {"read_network": {"enabled": true}}
}
```

Enable a member only when the executor, the application code that performs the actions, implements it and the task needs it. `javascript_exec` carries an extra restriction: it runs with the page's full privileges, so keep it to sessions that hold no credentials. Browser use supports Claude Opus 4.8 and later, Sonnet 5 and later, Haiku 5.5, and Fable and Mythos models, and isn't available in Managed Agents.